**Q: Besides accuracy, what should I measure for a support ticket classifier built on Claude? Real numbers would help.**

Track 95th percentile response time and average cost per classification. Reference answers in the evaluation set of the July 2024 Claude Cookbook "Retrieval augmented generation" guide name those as key metrics for a Claude ticket classification system. One routing example in that set reported 89.01% accuracy, a 95th percentile response time of 1.61 seconds, and a cost of $0.0004 per request. Those values belong to that one example. Note the exact definitions too: response time is measured at the 95th percentile, not as an average, and cost is per request, not a total.